**I run operations, not legal, and use-case-triage is about to reject a request from sales. I haven't talked to counsel. What will the write-up for my attorney contain?**

For a non-lawyer facing a NOT APPROVED result that no attorney has reviewed, the use-case-triage skill in the ai-governance-legal plugin (anthropics/claude-for-legal) has Claude prepare a 1-page brief. It sets out the use case and its scope, then identifies the specific red line (an automatic-no rule) or registry entry that blocks it. Next it describes what a narrower version might look like that could clear the elevated governance tier, if any such version exists. The brief also anticipates what the business will likely ask the attorney for, and it lists the three questions to put to the attorney before accepting the no.